In a config file written months ago, a landscaping firm's script records that the "crew" label on Claude projects accepts only names from a fixed list. The owner has since opened that label to free text, and the script's validation step now has no list to compare against.

An organization owner can switch a project tag key between **Predefined values only** and **Any value** in claude.ai at any time. Code that calls the Claude Admin API project tag endpoints (beta, header `ce-project-tags-2026-10-09`) should therefore not store `allow_any_value` between runs. The setting belongs out of the config file, read fresh on every run.

A key that was switched to any value keeps its list, but the API doesn't return that list. Values archived on the list stay refused, so a retired crew name can't be set on a new project even though free text is now accepted.